Transcripts of Claude Managed Agents sessions persist until the developer deletes them. The reason is that a session is a stateful resource. This holds for a session that ran an outcome, the beta feature where the agent works toward a described result and a grader checks it against a rubric. Reaching the last evaluation, or moving to `idle`, does not remove the transcript; it stays stored until it is deleted.